A volunteer coordinator added Claude to a Slack channel for a fundraising drive. The drive is over, the channel is now used for sharing photos, and she sees no reason for Claude to be there. Making it answer only when tagged isn't what she's after; she wants it gone.

When quieting isn't enough, Claude Tag can be removed from a channel with a slash command run in that channel:

```text
/remove @Claude
```

This ends Claude's presence there, and it can no longer read or post in that channel. Any member can run the command unless the Slack admin restricts it, so if it isn't available to her, the Slack admin is the person to see. Admins have further options for limiting where Claude Tag operates, up to full removal from the workspace.